Field engineers at a utility company connect irregularly, so Rafael's fleet will run a mix of old and new Claude Desktop versions for weeks. He wants to adopt the newer way of locking devices to one mode without leaving the stragglers uncovered.

The newer key, `deploymentMode`, requires Claude Desktop 4.16336.0 or later; earlier versions read `disableDeploymentModeChooser`. While the fleet updates, a profile that gains `3p` (use the organization's managed connection), or gains `1p` (always standard Claude Desktop) and sets nothing to connect to, should also set `disableDeploymentModeChooser` to `true` until every device has updated. On a device that gets configuration from a bootstrap server, Rafael sets `disableDeploymentModeChooser` in the server's response too.

He also inspects any profile exported from the in-app configuration window. If it doesn't set `disableDeploymentModeChooser` to `true`, he adds the key to the exported file.